**Inspecting a tool call before it runs (Python Agent SDK)**

To see which tool is about to execute and with what parameters, an application built on the Python Agent SDK uses a hook callback for the `PreToolUse` event. The callback finds the tool's name under `tool_name` (`str`), its input parameters under `tool_input` (`dict[str, Any]`), and a unique identifier for that tool use under `tool_use_id` (`str`). The type that describes this dictionary is `PreToolUseHookInput`.

```python
def show_pending_call(hook_input):
    print(hook_input["tool_use_id"], hook_input["tool_name"])
    print(hook_input["tool_input"])
```